**Decision guide: Claude API, Amazon Bedrock, or Vertex AI for a document-heavy app in late 2025**

Two features that mattered for knowledge base applications reached the three platforms on different dates in 2025.

| Feature | Claude API | Amazon Bedrock | Vertex AI |
|---|---|---|---|
| 1M token context window, Claude Sonnet 4 | Beta, August 12 | Beta, August 12 | Available August 26 |
| Search result content blocks without a beta header | August 8 | November 21 | August 8 |

**If the plan was to place whole documents in the prompt,** the context window decided it. A context window is the amount of text, counted in tokens, that the model can work with at once. Claude Sonnet 4's 1M window began as a beta on the Claude API and Bedrock, and Vertex AI followed two weeks later. The rate limit increase for that window on August 26, 2025 was announced for Claude Sonnet 4 on the Claude API.

**If the plan was to retrieve passages and cite them,** search result content blocks decided it. They launched in beta on July 3, 2025, behind the header `search-results-2025-06-09`. Tools could return results with source attribution, and Claude cited them automatically at a quality matching web search citations. Custom knowledge base applications no longer needed document workarounds. The August 8, 2025 exit from beta named only the Claude API and Vertex AI; Bedrock's header-free availability was announced on November 21, 2025.

**If the application's own tools returned documents,** a later change applied. A client-side tool is one that the developer's application runs, and support for citable documents in client-side tool results launched on September 3, 2025.